**Keeping a company on the model versions it has tried**

Priyanka administers developer tools at a logistics firm. She wants her engineers to use only the model versions her team has already tried on its own code, with no new release getting through before she adds it herself.

Claude Code 2.1.283 added two managed settings that give her this control. The first is `availableModelsMatch`. When it is set to `"exact"`, each entry in `availableModels` allows only the model version that the entry names. A new release therefore stays blocked until Priyanka lists it.

The second setting, `deniedModels`, works from the other side. It blocks specific models even when `availableModels` allows them. If Priyanka wants one particular model kept out regardless of what the allow list permits, she names it in `deniedModels`.